A school district's help desk technician keeps a spreadsheet of staff who should leave the curriculum group, and she needs to know which columns her removal script must read. Her district is a Claude Enterprise organization, the only kind with access to the RBAC Groups API.

The Remove RBAC Group Member endpoint of the Claude API identifies its target with two path parameters, both strings. `rbac_group_id` holds the ID of the RBAC Group, and `user_id` holds the ID of the User being removed. Both go into the URL:

```
DELETE /v1/organizations/rbac_groups/{rbac_group_id}/members/{user_id}
```

Her spreadsheet needs those IDs, which look like `rbac_group_012rppKaSVsmTo6NqRDXQXNF` and `user_01WxYzAbCdEfGhJkMnPqRsTu`. If the curriculum group was provisioned by an identity provider (source type `"scim"`), the API cannot change its membership.